To read one RBAC (role-based access control) Role into a Terraform configuration, the role's ID is the only input needed. That ID goes in the String argument `rbac_role_id`, the sole required field of the `anthropic_rbac_role` data source. This data source ships with the Anthropic Terraform provider, currently a public beta, which `terraform init` installs from the Terraform Registry for any configuration that uses `source = "anthropics/anthropic"`.